An on-call engineer sees a `503` in the logs of the job that approves connectors, yet a colleague reports that the connector already works. She wonders whether to roll something back.

Approve Connector Request in the Claude Admin API runs in steps that each take effect on their own. A `503` means that the call may have stopped part of the way: a Connector it enabled stays enabled, and members it approved stay approved. Repeating the call finishes the job.

One `503` is more specific. Error code `block_not_removed` means that everything was done except removing the Connector Request Block, the setting that stops members from asking for the connector. She can finish by repeating the call or by deleting the block.

The Connectors API is in beta for Claude Enterprise organizations only, not Claude Platform (Claude Console) organizations or those with HIPAA readiness enabled.